Ten seconds is the suggested pause for a workshop participant who gets rate limited on shared wifi while running one of six short Messages API programs. After the wait, the participant runs the same file again. This advice comes from the README of "Building blocks: a code-along", the building-blocks folder in cwc-workshops, Anthropic's GitHub repository of materials from its Code with Claude workshops.